# Questions and answers: shell access in Claude Code 2.1.287

Version 2.1.287 of Claude Code, dated October 1, 2026, included several changes to how Claude works through a shell.

**Can denying Bash on Windows leave Claude without any shell?**
Yes. Denying the Bash tool can also turn off the PowerShell tool, and Claude then has no shell tool. The release added a warning at startup on Windows for that situation.

**Does a self-hosted runner machine need the GitHub CLI to call `gh api`?**
Not in one specific setup. The release added a built-in `gh api` to the self-hosted runner for sessions using Anthropic-managed git, on macOS and Linux machines where the GitHub CLI is not installed.

**Does that built-in cover everything?**
No. It was released as REST only.

**What happens when a shell command writes through a symlink stored in the repository?**
The answer depends on where the link leads. If a repo-committed symlink carried the write onto a sensitive file or out of the working tree, 2.1.287 had Claude Code state where the write would land and wait for a person. For example, a committed link that points to a folder outside the project would cause a write through it to stop for review.

**Are commands that use `~` as the target treated differently?**
No. The symlink change applied on lines with a `~` target too.